Upgrading a project's Claude model and revisiting its `output_config.effort` setting do not need separate requests in Claude Code. State both goals in one line, naming the target model and adding the instruction to re-tune effort. The `claude-api` skill accepts the combined prompt through its `migrate` subcommand, for example `/claude-api migrate this code base to the latest Claude Opus model and re-tune effort`.